**SEP-2243: header and body must match**

SEP-2243, a Model Context Protocol (MCP) proposal created on 2026-02-04, sets a validation rule for the Streamable HTTP transport. Servers that process the request body MUST reject a request when values in its mirrored headers, such as `Mcp-Method` or `Mcp-Name`, differ from the values in the body. The obligation falls on the MCP server itself and also on any network intermediary that processes the message body.